An IT consultant supports several clients who use Claude, and each has asked the same thing: can staff turn the tools they build in Claude into desktop programs? One client is on Team, another on Enterprise, and a third runs a hybrid deployment.

The feature in question is "Install as app," which turns a Claude artifact into a Mac or Windows app. As announced on November 24, 2026, it was rolling out in beta on all plans, with two exclusions: HIPAA-ready organizations and hybrid deployments can't use it. That rules out the third client.

Defaults differ for the other two. On Team, the feature is on by default, with full access off; full access is the permission level that lets apps run programs and read, change, or delete files. On Enterprise, "Install as app" is off until an owner turns it on.